**Decision guide: should you set `inference.metadata.user_id` on a self-hosted Claude Managed Agents server?**

Some model calls from the server carry the label `cma-server` in the request body field `metadata.user_id`. The setting `inference.metadata.user_id` swaps the label for an identifier that you pick. Work through these points before using it.

**1. Where do your model calls go?**

| Destination | Carries `metadata.user_id` |
| --- | --- |
| Claude API | Yes |
| Microsoft Foundry | Yes |
| Model gateway accepting Claude API requests | Yes |
| Amazon Bedrock | Never |
| Claude Models on Google Cloud (Google managed) | Never |
| Model gateway with another request format | Never |

On the "Never" rows the setting does not apply.

**2. What does the default reveal?** Every server sends the same label, so `cma-server` does not itself identify your deployment, users, or sessions. It names the server software, as does the `User-Agent` header, which gives the software and version on all model calls and model-listing requests without identifying the deployment. Anthropic can count self-hosted usage with either value where it arrives, and the label works even if a proxy removed the header. On Claude API calls, your organization is identified by the server's credential.

**3. Who else receives the value?** When a model gateway or proxy forwards a call to another provider, `metadata.user_id` can go along. Choose an identifier with that route in mind.

**4. Does your proxy accept the field?** Whether it holds the label or your identifier, your proxy or gateway on a "Yes" row has to accept `metadata.user_id` in the body. Rejection makes every model call fail.